No second request is needed when a Claude workspace should get a new value for one limiter type and fall back to the organization's value for another in the same rate limit group. An integer sets an override and Python's `None` clears one, side by side in a single list:

```python
client.organization.workspaces.rate_limits.update("rlt_01NwFawrTvAijwqn8AjKVBPS", workspace_id="wrkspc_01JwQvzr7rXLA5AGx3HKfFUJ", limits=[{"type": "requests_per_minute", "value": 2000}, {"type": "input_tokens_per_minute", "value": None}])
```

The group's ID leads without a keyword, while the workspace and the list are named arguments. This is the Python SDK's `update` method for the Rate Limits API (Admin API), an operation that Claude Platform on AWS doesn't offer.